**Q: If the contract already has a clause binding subprocessors, vendor-ai-review just marks that issue as done, correct?**

Not quite. Finding flow-down language, the wording that passes the vendor's obligations to its subprocessors, starts a further check. The `vendor-ai-review` skill in Anthropic's claude-for-legal repository tells Claude to do three things when such language is present in a vendor AI contract. First, Claude quotes it. Second, it verifies that the language covers the specific term that was flagged, such as training-on-data or data retention. Third, it flags whether the language is enforceable. The skill frames enforceability as a question of who holds the right: "who can enforce it — you, or only the intermediate vendor?" Here "you" is the customer reviewing the vendor's terms.